A result of `needs_revision` means the grader in Claude Managed Agents (beta) has sent the agent into another iteration of its outcome, the goal scored against a rubric. A client loop that quits at any `span.outcome_evaluation_end` event would then stop reading while the session is still at work. The loop should exit when the session is idle and not waiting on the client:

```js
event.type === 'session.status_idle' && event.stop_reason?.type !== 'requires_action'
```

This check, unchanged by outcomes, is the idle-break gate.